`"acceptEdits"` is a Claude Agent SDK permission mode that auto-approves file edits and common filesystem commands (`mkdir`, `touch`, `mv`, `cp`, etc.) inside your working directories. Other Bash commands follow the default rules. Choose it for agents that edit files on a dev machine, when you trust Claude's edits and want faster iteration, for example during prototyping or in an isolated directory. TypeScript sets it with `permissionMode`, and Python sets it as follows:

```python
options = ClaudeAgentOptions(permission_mode="acceptEdits")
```